**Entering the Agent Proxy key without `sudo` recording it**

`sudo` can capture a typed key when `sudo -l` shows `LOG_INPUT`, `log_input` or `log_ttyin`. In that case, on the VM for Claude Code's self-hosted Agent Proxy (public beta), sign in as root without `sudo` and run the second command instead of the first:

```bash
sudo -u agent-proxy bash /usr/local/sbin/save-agent-proxy-key
runuser --pty -u agent-proxy -- bash /usr/local/sbin/save-agent-proxy-key
```

Have the `Agent proxy key:` prompt on screen before issuing the key. This root-owned, mode 755 key script takes input through `read -rs`, saves it with `printf '%s' "$KEY" > "$KEY_FILE"`, and confirms with `Saved`.